To learn whether a sales playbook uploaded to Claude is being read, an enablement manager at a solar installer asks for a read counter. The first prototype reports dozens of reads by one person in an afternoon and none by a colleague who clearly had it open.

The prototype counts `claude_file_viewed` activities from the Compliance API Activity Feed, and these do not measure reading. Any `claude_*_viewed` type, including `claude_chat_viewed` and `claude_project_viewed`, is recorded each time a Claude app loads that content from Anthropic's servers. Repeated loads are not deduplicated.

The web, desktop, and mobile apps load at different moments, sometimes in the background, and they can show a cached copy with no load at all. Counts therefore differ by platform and match neither screens viewed nor messages sent. The counter can honestly be labeled "app loads," not "reads."